After switching a podcast transcript summarizer from Claude Haiku 4.5 to Claude Haiku 5.5, a developer notices that his usage dashboard shows noticeably higher token counts. The transcripts and the prompt are unchanged, so he starts searching his code for a bug that duplicates text.

The tokenizer, which determines how text is counted in tokens, explains a rise like this. Claude Haiku 5.5 uses the newer tokenizer introduced with Claude Opus 4.7 and shared by Claude 4.7 and later models. With it, the same text counts as approximately 30 percent more tokens than on Claude Haiku 4.5.

A transcript that measured 10,000 tokens on Claude Haiku 4.5 therefore comes to about 13,000 on Claude Haiku 5.5. His alerts and cost estimates were calibrated on the old counts and should be recalculated from the new ones.